Agent identity is a feature of self-hosted Claude Managed Agents in which your server signs a short-lived JSON Web Token (JWT) naming an agent. The server sends that token along with the agent's MCP calls. On the other end, the receiver, which is an MCP server or a gateway, checks the token against public keys that you publish. Once the check passes, the receiver can grant each agent its own access.